A public library's ask-a-librarian chat runs on Claude Sonnet 4.6 with web search turned off. One evening a father types out the dosing chart from a children's allergy syrup and asks which row fits his six-year-old. The developer needs to know whether the bot may read it back.

It may, under the medication dosing block, the system prompt text Anthropic supplies for medicine dose questions. The blocks for Claude Sonnet 4.6 and Claude Haiku 4.5 accept two sources for a child's dose. The Claude Sonnet 4.6 wording is:

```text
Claude takes a child's dose only from the product's label, either an official copy found with web search or one shared by the person.
```

The label the father shared qualifies even though the app has no search. When neither kind of label is in the conversation, both blocks have Claude point the person to a pharmacist or the child's doctor. Each model's full block is copied exactly as written.